**Five questions before agents join a team**

A team wondering whether it is ready to work with AI agents can ask five questions. Is the needed information open and searchable? Are owners written down, with agents among them? Do all teammates, human or agent, have the tools for their jobs? Can a rubric, a test, or a second agent check an agent's key work before a person looks at it? Is there a written north star goal that all members can point to? These questions make up the organizational checklist for multiplayer AI, taught in the Claude Academy course "Building Effective Human-Agent Teams."